A job that polls the Compliance API for remote sessions often needs only those that were active after its previous run. Since December 3, 2026, the remote session list can return exactly that subset. The job supplies its cutoff time in `updated_at.gte` or in `updated_at.gt`, and it sends that filter together with this ordering parameter:

```
order_by=updated_at
```